**Does Claude Code cache each file separately, so one change only reprocesses that piece?**

It doesn't. The prompt cache has no per-file or per-segment granularity. The API compares the beginning of each request, known as the prefix, with content it processed recently. On an ordinary Claude Code turn, that prefix is the whole previous request, and the latest exchange is the only new material. Matching is exact, so if something changes at any point inside the prefix, everything that follows that point gets recomputed, including content that is itself unchanged. Where a change sits in the request determines how much is lost.